A 403 from Sentry within MCP tool results, a session ending in `mcp_authentication_failed_error`, or an `invalid` result from the `sentry-login` validation probe can each appear even though OAuth consent went through and the credential was saved. One cause is a Sentry organization that refuses OAuth tokens bound to a user, as those enforcing SSO or similar identity policies can. Repeating the sign-in does not solve it. Issues in such an organization are unreadable to the Sentry autofix quickstart, the Claude Managed Agents project in anthropics/claude-quickstarts.